**`GIT_SSL_CAINFO` in the Anthropic Sandbox Runtime (srt) Windows sandbox**

`GIT_SSL_CAINFO` is the environment variable that points git at a PEM bundle of trusted roots inside the alpha Windows sandbox of Anthropic Sandbox Runtime (srt). The sandbox steers git to its OpenSSL backend, which reads a PEM bundle and ignores the Windows certificate store. A host must set the variable when two conditions hold: it does not terminate TLS itself, and its network path needs a root found only in the certificate store, as with a TLS-inspecting corporate proxy. The bundle it names has to contain that root.